**`server_api` and `workload_api`**

`server_api` and `workload_api` are alternative configuration blocks for the SPIRE OIDC Discovery Provider, the helper that publishes signing keys Anthropic uses in Claude API federation. `server_api` connects the provider to SPIRE Server's privileged API socket. `workload_api` takes `socket_path` and `trust_domain` and obtains the bundle through a SPIRE Agent's Workload API. The latter fits when the provider should have no Server API access or its node cannot reach the Server.

```text
server_api {
    address = "unix:///run/spire/sockets/private/api.sock"
}
```